**Q: I assumed Claude Cowork was desktop-only, but a friend uses it on her phone. My company is on Enterprise and I can't find it there. What's going on?**

Claude Cowork isn't limited to the Claude Desktop app. It is also available on the web and in the Claude mobile app, subject to your organization's settings. On Enterprise plans, an Owner has to turn on the setting called "Cowork in the cloud", and it is off by default, so ask an Owner whether it's enabled. If you are on a custom role, you also need the Cowork in the cloud capability. Separately, the unified Claude experience, which combines Chat and Cowork, reaches web and mobile without that setting.